**Marking charts of made-up values as simulated**

A chart built from made-up values should say on its own face that it is simulated, and a bar's end label should hold a single number. These two rules were written into Claude Code with the 2.1.336 release, whose changelog lists them together as an update to the bundled dataviz skill.